**Pressing Ctrl+L twice in fullscreen used to clear my conversation. Why doesn't it anymore?**

The shortcut was removed. Claude Code 2.1.238, released August 20, 2026, changed Ctrl+L and Cmd+K in fullscreen so that they always just repaint the screen, and the double-press shortcut for `/clear` went away with that change. To clear, type `/clear` yourself instead of pressing either key combination twice. The same change dealt with a related problem: 1-row nvim terminals stopped triggering automatic `/clear` loops. You can use Ctrl+L or Cmd+K in fullscreen to redraw without setting off `/clear`.